Having the key checked as part of attaching it is how the Anthropic Terraform provider works on Claude Platform on AWS, where you declare the `anthropic_external_key` resource and put `external_key_id` on an `anthropic_workspace`. If instead Terraform only applies the key resource, and verifying and attaching happen afterward in the Claude Console, you are following the procedure for Claude Models on Google Cloud (Anthropic managed). Both routes need Anthropic to have access to the encryption key first, and both end in an attachment that you can't detach or replace.